Changing only the model in a Claude Sonnet 5.5 request that runs with thinking off, say to Claude Haiku 5.5, leaves behind a thinking type that the new model cannot take. The Claude API answers with a 400 `invalid_request_error` stating that `"thinking.type.between_tools"` is not supported for this model, and the fix is to send a type the new model accepts. Claude Sonnet 5.6, which always thinks, returns a longer version of that error, recommending adaptive thinking (`"thinking.type.adaptive"`) with `"output_config.effort"` at `"low"`.